MCP connection counts of 0 in Claude for M365 telemetry do not prove that no MCP server is connected. On a third-party platform connection, including one your organization manages from the Enterprise Admin Console, the counts stay at 0 even with servers from the deployment's configuration connected, because a Claude account's connectors are never loaded there. The end of that loading is when the add-in takes the counts and the three `mcp.fetch_*` attributes, covering all servers connected or failed at that point, configured ones included. The counts appear on the `agent.query` span.